While reviewing a colleague's automation, Freya wants to confirm exactly which outside identity tokens will be let in. She has the saved response from the setup call and needs to know where the conditions are recorded.

The call was to the Claude API's beta Create Federation Rule endpoint, `POST /v1/organizations/federation_rules`. In the returned rule, `match` holds the conditions a verified JWT must satisfy, and it can contain four fields:

```json
"match": {
  "audience": "audience",
  "claims": {"foo": "string"},
  "condition": "condition",
  "subject_prefix": "subject_prefix"
}
```

These values are placeholders, and `claims` maps claim names to strings. All populated fields must pass. At creation, at least one of `subject_prefix`, `claims` or `condition` is required. A wildcard-only prefix like `*` does not count, `audience` alone is not sufficient, and neither is an `iss` entry in `claims` equal to the issuer's own `issuer_url`.